**Q: Could someone lay out the basic user profile operations in the Anthropic TypeScript SDK's beta client? I especially need to know which verb an edit uses.**

An edit uses POST. On `client.beta.userProfiles`, `update` sends POST /v1/user_profiles/{user_profile_id}, and `retrieve` sends GET to that path. `create` sends POST /v1/user_profiles. These three methods all return a `BetaUserProfile`.

Two further methods have their own return types. `list` sends GET /v1/user_profiles and returns a `BetaUserProfilesPageCursor`. `delete` sends DELETE /v1/user_profiles/{user_profile_id} and returns a `BetaDeletedUserProfile`.

```ts
client.beta.userProfiles.create({ ...params });
client.beta.userProfiles.retrieve(userProfileID, { ...params });
client.beta.userProfiles.update(userProfileID, { ...params });
client.beta.userProfiles.list({ ...params });
client.beta.userProfiles.delete(userProfileID, { ...params });
```